**Fable and Mythos: is mid-session system context limited to the 5.2 releases?**

*We have one agent on Claude Fable 5 and another on Claude Mythos 5.1 in Claude Managed Agents. I heard `system.message` is gated by model, so I'm bracing for an upgrade to 5.2 on both.*

No upgrade is needed for this feature. The `system.message` event, which appends system-level context partway through a session, is indeed model-gated, but both of your models are supported. In the Fable line, Claude Fable 5, Claude Fable 5.1 and Claude Fable 5.2 all accept it. In the Mythos line, the same holds for Claude Mythos 5, Claude Mythos 5.1 and Claude Mythos 5.2. The check applies to the agent's primary model, so what counts is that one of these models fills that role.